Kwame handles operations for a market research firm. Before his analysts start collecting web data through Claude, he asks what the plugin offers for looking at a job, seeing the other jobs, reading a log and stopping something that should not continue.

The Apify plugin for Claude has four tools with names that concern runs of Actors. Actor is Apify's word for one of its scraping, crawling, data extraction or web automation tools. The four run tools are:

```
get-actor-run
get-actor-run-list
get-actor-run-log
abort-actor-run
```

Going by the names, they line up with Kwame's four questions: a single run, a list of runs, a run's log and aborting a run. Three start with `get-actor-run`, and `abort-actor-run` is the only one with a different verb. All are shown under Tools on Apify's Claude marketplace listing.